In the folder `~/deploy`, a climbing-gym chain's developer keeps the settings for the Kubernetes connector that lets Claude see class bookings. Now the gear shop wants a second one, and he plans to edit the same files and run Helm again.

A second Claude Enterprise MCP tunnel stack should start in a new directory. That way the bookings install keeps its own `values.yaml` and `rendered.yaml`.

The new install also needs a distinct name that still contains `mcp-tunnel`, for example `mcp-tunnel-3`. On Helm, that one name appears in three places:

| Item | Name |
| --- | --- |
| Release | `mcp-tunnel-3` |
| Namespace | `mcp-tunnel-3` |
| Secret holding the certificates | `mcp-tunnel-3` |

He chooses the first two, and the certificates' Secret takes the same name. Reusing `mcp-tunnel` while the bookings install has it can replace the running stack.